Fusion is a connection included in the Claude for Manufacturing plugin on the claude.com marketplace. Under "What's included", the plugin's listing shows it with the label "Sends data to another service". The listing separately names Autodesk Fusion as one of the systems that the plugin works with once connected, alongside Microsoft 365, Oracle NetSuite and Infor M3.